To see which workspaces a telemetry destination has on its workspace list, with the most recent entry at the top, an organization sends a `GET` request to the destination's `workspaces` path in the Claude API. The destination's ID goes in place of `{destination_id}`:

```
GET /v1/organizations/telemetry_destinations/{destination_id}/workspaces
```

This newest-entry-first listing is the endpoint called List Telemetry Destination Workspaces.